# Before and after: a product category schema with a self-reference

A catalog service on the Claude API defines `create_category`, where every category may name a parent category of the same shape. The team wants `claude-opus-5-6` to call it through programmatic tool calling, in which Claude's code calls tools from a code execution container (tool version `code_execution_20260120` or later).

**Before.** The `input_schema` points back to itself:

```json
{
  "type": "object",
  "properties": {
    "name": {"type": "string"},
    "parent": {"$ref": "#"}
  }
}
```

Direct tool calling accepts this reference cycle. Once `allowed_callers`, the list of who may invoke the tool, includes a code execution version, the request is refused with a `400 invalid_request_error` whose message contains `Circular $ref detected`.

**After, version A: a plain object.** The recursive property becomes untyped inside, and prose carries the structure:

```json
"parent": {
  "type": "object",
  "description": "Parent category: an object with name and an optional parent of the same shape."
}
```

**After, version B: fixed depth.** The levels are written out by hand, and the innermost `description` covers anything deeper:

```json
"parent": {
  "type": "object",
  "properties": {
    "name": {"type": "string"},
    "parent": {
      "type": "object",
      "properties": {"name": {"type": "string"}},
      "description": "Grandparent. Higher ancestors nest under a further parent key."
    }
  }
}
```

Both versions remove the cycle, which is one of the two ways past the error.

**Not changing the schema.** The other way leaves the `$ref` in place and makes `create_category` direct-only, either by dropping `allowed_callers` or by setting it to `["direct"]`. The catalog's remaining tools in that request keep their programmatic access.